Four request profiles power a SQL analytics copilot, each with its own `thinking` type. After the same `block_binding` object is merged into all four, only one profile still works, even though the beta header `thinking-binding-controls-2026-08-01` is on every call.

`block_binding` opts a Claude API request into enforcement of the preserved-thinking check, which tests whether replayed thinking blocks still match the conversation before them. Its acceptance depends on the thinking type:

- `"disabled"` with `block_binding` is a 400 on every model.
- `enabled` is a 400 on Claude Fable 5.2.
- `"between_tools"` on Claude Sonnet 5.5 rejects `block_binding`.
- `adaptive` is the type to pair it with on a model that runs the check.

The working form:

```json
"thinking": {"type": "adaptive", "block_binding": {"prefix_mismatch_behavior": "drop_block"}}
```